Rafael is building an internal tool on the Agent SDK and wants his own code to decide, case by case, whether a large multi-agent job may begin. A fixed allow rule is too blunt for him.

Such a job is a Claude Code dynamic workflow, a script orchestrating many subagents (paid plans, API access, supported cloud platforms; enabled in `/config` on Pro). The Agent SDK and `claude -p` show no approval prompt, but several routes besides a rule can let the Workflow call through:

* His host approves it from a `canUseTool` callback, or from the MCP tool passed to `--permission-prompt-tool`.
* A `PreToolUse` hook returns `"allow"`.
* In auto mode, the classifier reviews the call and can approve it.
* The session runs in bypass permissions mode.

In plan mode, a hook's approval alone doesn't start the workflow, so Rafael needs a permission rule or his host's approval there.